Competitors bidding more, known as auction pressure, is the usual explanation when ad results hold steady while cost per result creeps up slowly. The campaign is usually not broken; the channel is getting more expensive, which calls for a talk about pricing and not about optimization. A different pattern, spend and cost per result climbing together, shows an audience that is running out, where extra budget brings worse results. The ad-manager skill's diagnostics reference in Anthropic's Small Business plugin describes both, and it names the second as the discipline's most common misread.